Three kinds of resource can be attached to the sessions that a Claude Managed Agents deployment creates: an uploaded file, a GitHub repository and a memory store. To see these attachments from Terraform, read the Anthropic Terraform provider's `anthropic_beta_deployments` data source. Every deployment it returns under `items` carries a read-only `resources` list, whose entries appear as `file`, `github_repository` or `memory_store` nested attributes.